**Help desk questions about blocked sensitivity labels in Claude**

Owners on Claude Enterprise plans can pick Microsoft Purview sensitivity labels for Claude to block. The feature is in beta, and these answers focus on the Microsoft 365 connector.

**Why was my file refused when its label isn't on the blocked list?**
Claude blocks content whose label it can't determine. See whether the file is encrypted, password-protected, or damaged, and have an admin confirm that the required SharePoint and Purview settings are on.

**Why can't Claude open a OneNote notebook or overwrite a labeled document?**
OneNote, Loop, and Whiteboard items are always refused as long as the list contains a label. Replacing a file's content is refused whenever Microsoft reports any label on that file, blocked or not.

**If encrypted files can be refused anyway, can we leave encrypting labels off the list?**
No. Add every encrypting label that you want blocked, and don't count on the encryption to keep the content from Claude.

**What if the opposite happened and a labeled item got through?**
Verify that the precise label or sublabel is listed. Wait a few minutes if the label was just applied, or 30 minutes if the list was just edited. Then review the SharePoint and Purview settings, since a label that Microsoft doesn't report is one the connector can't block.

**Can the audit logs show which items were refused?**
They can't, because Claude's audit logs have no event per blocked file or email. They do record label additions and removals, along with connecting or disconnecting a Microsoft Entra tenant.